**Q: A teammate wants us to spend an afternoon setting up hooks in Claude Code. What problems would that really solve for us?**

Anthropic's December 11, 2025 article on configuring hooks (shell commands that run automatically on Claude Code events) names three categories of problems. The first is repetitive manual steps: a PostToolUse hook can run your formatter after file changes, and a PermissionRequest hook can auto-approve `npm test`. The second is enforcing project-specific rules, such as blocking dangerous commands, validating file paths before writes or checking naming conventions, with guardrails that run every time rather than only when someone remembers. The third is injecting dynamic context without manual effort: a SessionStart hook can feed Claude your git status and TODO list, and a UserPromptSubmit hook can append sprint priorities to every request.